The object form of an entry in a Claude Code plugin's `dependencies` array sets a version constraint. It has three fields, each a string. `name` is required and is the dependency's plugin name as it appears in its marketplace entry. `version` is a semantic-version range. `marketplace` is a different marketplace in which to resolve `name`, and a cross-marketplace allowlist controls such dependencies. If `marketplace` is omitted, Claude Code looks in the declaring plugin's own marketplace.

```json
{ "name": "db-migrate", "version": "^3.0" }
```